**I'm thinking about leading an MCP Working Group. How much does a Lead have to deal with the Core Maintainers, and is there regular reporting?**

Expect ongoing contact. SEP-2149, the Model Context Protocol's Final group governance proposal created 2025-01-15, asks Working Group Leads to solicit feedback from one or more Core Maintainers on the group's general direction on a continuous basis. When a decision is blocked, the Lead escalates it to Core Maintainers with clear context. For reporting, the Lead provides quarterly status updates to the Community and Core Maintainer Group. The Lead also maintains the working group's roadmap. These duties come on top of the ones shared by all group Leads, such as running meetings and maintaining documentation.